**Project and workspace in the path of a vault credential request**

Four values fill the URL when a vault credential is read through `claude.googleapis.com`: the project, the workspace ID, the vault ID and the credential ID, in that order.

```
https://claude.googleapis.com/v1/projects/$ANTHROPIC_GOOGLE_CLOUD_PROJECT/locations/global/workspaces/$ANTHROPIC_GOOGLE_CLOUD_WORKSPACE_ID/invoke/v1/vaults/$VAULT_ID/credentials/$CREDENTIAL_ID
```

Project and workspace come before `/invoke`, and the vault and credential come after it. This address reaches the Claude API's beta Retrieve a Credential endpoint on Google Cloud (Anthropic managed).